Zoom Agentic Search lets users ask questions directly within Claude and receive a synthesized response, according to its Claude Marketplace listing. The listing presents this as an alternative to analyzing raw transcripts or chaining together multiple tools. Four kinds of material serve as context for the response: the user's latest meeting summaries, work conversations, documents and connected data sources.